A personalized follow-up email can be drafted by AI, and customer feedback can be summarized by it, on the condition that a person reviews the result before anything goes out. The AI's part is drafting, preparing or organizing, and the decision stays with the human. In the "Mapping automation opportunities" exercise of the Claude Academy course AI Fluency for Small Businesses, such tasks fall under the label "AI can assist, human decides".